**We already track every office and data center range in our own network inventory system. Is there a reason to connect it to Claude, or is clicking through settings good enough?**

Connecting it makes sense when you want that system to keep your Claude organization's IP allowlist current. The IP allowlist Admin API, currently in beta, lets your own systems read and replace the list. Three jobs suit it well:

- Adding an address. While the allowlist is on, requests from an office's new IP address are blocked until someone adds it.
- Cleaning up, by removing ranges that you no longer use.
- Auditing, by reading the list to see what it holds.

Your inventory system must send the full list on each write, since omitted ranges are removed. Turning the allowlist on or off stays in settings.